# Support reply: "Where is the display setting on my Managed Agents agent?"

**The question.** "We run long data-cleanup jobs with Claude Managed Agents, and people think the job has hung. I want to turn on progress updates, but I can't find `thinking.display` in the agent's configuration."

**The reply.** That setting doesn't exist in Managed Agents. An agent has no `thinking` field, so it has no place for a display value. To follow a Managed Agents agent as it works, use session events.

The symptom you describe is the one that progress updates address on the Messages API. They are short notes that Claude writes between tool calls, and an app shows each one as a status line so that a long run of calls doesn't look stalled. No reasoning appears on screen. If part of your product calls the Messages API directly, set `thinking.display` to `"updates"` there and send the `thinking-display-updates-2026-08-18` beta with each request, because the setting is in beta.

Check the model first. Nine models support the feature:

- Opus: `claude-opus-5-6`, `claude-opus-5-5`
- Sonnet: `claude-sonnet-5-6`, `claude-sonnet-5-5`
- Fable: `claude-fable-5-2`, `claude-fable-5-1`, `claude-fable-5`
- Mythos: `claude-mythos-5-2`, `claude-mythos-5-1`

Check the need as well, since progress updates are one of four options. If people should also read the reasoning, show a summary of the thinking. If the quiet period is while Claude thinks, thinking titles supply the status line. If people must receive exact text midway, such as a piece of code, give Claude a custom tool that sends a message.